More than 3,000 developers work in the Netflix organization whose use of AI is examined in a joint session from Netflix and Anthropic. Engineering leaders from Netflix and members of Anthropic's Applied AI team explain how the company scales AI-powered productivity across a developer base of that size. The session is technical in nature and can be watched on demand on claude.com, where it carries the title "Scaling AI Agent Development at Netflix: Production Insights with Claude Sonnet 4.5".